Seven server addresses give one Claude Cowork plugin its MCP connections to outside platforms. Granola is reached at `https://mcp.granola.ai/mcp`, Gong at `https://mcp.gong.io/mcp` and Figma at `https://mcp.figma.com/mcp`. Microsoft 365 uses `https://microsoft365.mcp.claude.com/mcp`, while Box uses `https://mcp.box.com`. Atlassian is at `https://mcp.atlassian.com/v1/mcp` and Notion at `https://mcp.notion.com/mcp`. The plugin that lists these connectors is Brand Voice, made by Tribe AI.